"Traffic class" is the term Claude API cost optimization uses for one distinct workload in a project. Sharing an API key does not merge classes: an interactive path and a nightly job remain two. The cost profile, the ranking of cost levers and every validation are carried out class by class, because cost per task means nothing once it is blended across them.